**Clarivate IPOne CompuMark Trademarks: An Overview**

The Claude marketplace on claude.com includes a plugin called Clarivate IPOne CompuMark Trademarks. It carries the tagline "Trusted Trademark Intelligence from Clarivate CompuMark," and its page offers an "Add to Claude" link. The listing calls the underlying server the Clarivate IPOne CompuMark Trademark MCP, where MCP stands for Model Context Protocol.

According to the listing, the server's purpose is to help teams search, review, and validate trademarks faster across global trademark registers. The listing attributes two qualities to the server in support of that aim. One is broad jurisdiction coverage. The other is a flexible set of search options, which the listing says covers mark names, phonetic variations, applicants, classes, goods and services, and filing details. By that description, a search can turn on how a mark is written, how it sounds, who applied for it, what it covers, or how it was filed.

Nine tools appear in the listing, and each name begins with the prefix `ip-one___` (three underscores):

```
ip-one___trademark-content
ip-one___trademark-count
ip-one___trademark-fulltext
ip-one___trademark-goods
ip-one___trademark-knockout-search
ip-one___trademark-search-field-names
ip-one___trademark-search-field-operators
ip-one___trademark-search-register-office-codes
ip-one___trademark-search
```

Five of the nine names contain the word "search." The remaining four end in `content`, `count`, `fulltext`, and `goods`. After the prefix, every name continues with `trademark-`.